`setPermissionMode()` and `setModel()` are methods of the `Query` object that `query()` returns in the TypeScript Agent SDK. The first changes the session's permission mode and the second changes its model. Both are available only in streaming input mode. Calling `setModel()` with `undefined` or with the string `"default"` resets the session to Claude Code's default model. A model change can also affect permissions: when the session is in `auto` mode and the new model doesn't support auto mode, the session changes to `default` mode.

```typescript
setPermissionMode(mode: PermissionMode): Promise<void>;
setModel(model?: string): Promise<void>;
```